**Asking mcp-review@anthropic.com to enable a test organization**

`mcp-review@anthropic.com` handles requests to enable Enterprise Managed Auth for a Claude Team or Enterprise organization that wants to test at an unmarked listing's URL but doesn't own the listing. The builder first adds a custom connector at that URL, in an organization that doesn't have the connector from the directory. The email states the listing's name, whether a tenant ID is needed, and the **Organization ID** shown in **Organization settings > Organization and access**.